Someone who analyzes sales data for a living has never called a language model from code. She wants to learn how to get access, adjust the settings of a request, send more than plain text, and receive the answer as it is produced. "Anthropic API fundamentals," the first of five courses in Anthropic's GitHub repository anthropics/courses, is aimed at these basics. It teaches the essentials of working with the Claude SDK, the software development kit for using Claude from code. The README names four example topics: getting an API key, working with model parameters, writing multimodal prompts, and streaming responses. It ends that list with "etc.", so the course covers more than those four. Anthropic's suggested order places this course first, ahead of the Prompt engineering interactive tutorial.